A 0% context reading at the very start of a Claude Code session has a simple cause: usage figures are reported by responses, and none has come back yet. The band above the prompt shows that zero until the first response reports its usage. The band is drawn by Token Weather, a mod in the anthropics/claude-code-playground repository, whose README lists this starting value among its notes.